**For tidiness I want explicit allow entries in our Claude Tag Bundle for hosts that the sandbox already permits. Any risk?**

Yes, you can end up with less access. When the channel's environment (Claude's sandbox) already allows a host, an allow domain entry can take access away, for example by refusing `POST` requests or breaking client certificates. By default the entry allows only `GET`, `HEAD`, and `OPTIONS` on port 443.

To keep a method or port working, list it in the match fields. This Python SDK call to the Claude Tag API (beta, Claude Enterprise only) keeps `POST`:

```python
client = anthropic.Anthropic()

domain = client.beta.organization.claude_tag.bundles.domains.create(
    "capp_011CZkZjLP1cWxj5EtMmdgbq",
    match={
        "hosts": ["status.example.com"],
        "methods": ["GET", "HEAD", "OPTIONS", "POST"],
    },
    action={"type": "allow"},
)
```